On Monday morning, a landscaping-quote assistant shows `invalid_grant` for its attempts to renew Claude credentials. The developer searches the response for a reason and finds none.

In Linked billing, a Claude Platform OAuth beta feature, `invalid_grant` on a refresh means that the customer's refresh token can't be used now, and the response doesn't say why. The first step is to stop refreshing that customer. Before linking anyone again, the developer checks two things:

1. **Is the customer's organization suspended?** If so, the customer stays linked and the refresh token is kept, since it works again after the suspension.
2. **Did every customer's refresh fail at the same time?** That points to a cause on the app's side, such as an archived workspace.

If neither applies, the token expired or was already used, the connection ended, or its workspace was archived. That customer has to be linked again.